**Q: Full list of the active MCP working groups?**

The Model Context Protocol (MCP) has fifteen active working groups. In alphabetical order, they are:

1. Apps
2. Core Primitives
3. File Uploads
4. Filesystems
5. Governance
6. Infrastructure
7. Inspector V2
8. Interceptors
9. Progressive Disclosure
10. Registry
11. SDK
12. Server Card
13. Skills Over MCP
14. Tasks and Events
15. Transports

All fifteen operate under their own charters, which fix scope, leads, and operations. Twelve of them have a listed Discord channel. Infrastructure, Interceptors, and Tasks and Events are the three with no channel listed yet.